**Q: Same request, same `interleaved-thinking-2025-05-14` beta, same `budget_tokens`. Claude Sonnet 4.6 thinks between tool calls and Claude Opus 4.6 doesn't. Bug?**

That's the expected behavior. With extended thinking (thinking type `"enabled"` with a fixed budget), the two 4.6 models treat the beta differently. Claude Sonnet 4.6 interleaves, meaning it thinks between tool calls, when the beta is present, although that use is deprecated in favor of adaptive thinking. On Claude Opus 4.6 the beta has no effect, and only adaptive thinking interleaves. One change addresses both cases: move the requests to adaptive thinking, which both models support on Claude Platform. That gets you interleaving on Claude Opus 4.6 and takes Claude Sonnet 4.6 off a deprecated path.